**Compaction, tool-result clearing and memory on the Claude API**

Compaction, tool-result clearing and memory are three Claude API features for managing the context of a long-running agent, and each acts in a different place. Compaction (`compact_20260112`, beta header `compact-2026-01-12`) compresses the whole context window into a summary when it grows too large. Tool-result clearing (`clear_tool_uses_20250919`, beta header `context-management-2025-06-27`) drops stale data inside the window that the agent could fetch again. Memory (`memory_20250818`, no beta header) moves information out of the window, so it survives across sessions. This is a rough mental model for deciding which feature to prioritize.